Priya, a TypeScript developer, repeats three chores daily: a lint-and-test routine before each commit, formatting files after edits, and copying stack traces out of the error tracker. Claude Code can be asked in plain language to set up automation for each.

A recurring task becomes a skill, which can be run as a `/command`:

```text
create a /precommit skill for this project that runs the linter and tests, then drafts a commit message
```

Repeat behavior, such as formatting after every edit, becomes a hook:

```text
write a hook that runs prettier after every edit to a .ts or .tsx file
```

An outside tool is connected with MCP, an open standard, so Claude can read from it directly:

```text
connect our error tracker via MCP so you can read its stack traces directly
```

Priya adjusts the skill name, file types and tool to match her project.